One server in the back office runs everything for a family print shop, including an agent that checks customers' flyer artwork. The owner's son, who maintains it, has no cloud storage account, and he habitually resets stacks by tearing them down along with their volumes.

No bucket is required. On Docker Compose, self-hosted Claude Managed Agents can keep Files API (preview) contents in the stack's `files` volume. Check that the host has 1 GiB of memory to spare, then add this to `compose.config.yaml`:

```yaml
files:
  store: {backend: directory, directory: {path: /srv/files}}
```

The setting is applied by stopping clients, letting idle sandboxes save their memory store files, and recreating `cma-server` and `sandbox`.

His reset habit has to go. Running `docker compose down -v` deletes the `files` volume and every file in it, and a database backup does not contain those files.